`review_expiry_days` is used twice in one lifecycle rule of the Enterprise Frontier Safeguards (EFS) Terraform file for a customer-held Amazon S3 bucket, once for current objects and once for noncurrent versions:

```hcl
rule {
  id     = "anthropic-efs-review-expiry"
  status = "Enabled"
  filter {
    prefix = "review-"
  }
  expiration {
    days = var.review_expiry_days
  }
  noncurrent_version_expiration {
    noncurrent_days = var.review_expiry_days
  }
}
```

By contrast, `anthropic-efs-transcripts-expiry` (`transcripts/`) and `anthropic-efs-review-summaries-expiry` (`review-summaries/`) take `transcripts_expiry_days` and keep noncurrent versions 3 days. A summary matches two rules and expires at whichever limit is shorter.